# "The app running this session is signed out of Claude"

```text
Remote Control stopped — the app running this session is signed out of Claude. Sign in there, then turn Remote Control back on
```

Claude Code sends this line to the Claude desktop app or IDE that hosts the session. It means the host app, which supplies Claude Code's login token, reported that it is signed out. Recovery takes two steps, both inside that app: sign in again, then turn Remote Control back on. The local Claude Code session continues in the meantime without Remote Control.